# Choosing between `s3_mount`, `s3_object` and `sandbox_path`

A Managed Agents (beta) session on Amazon Bedrock can point its agent at files through three resource types. Choose carefully, because a session's resources cannot be changed after it is created.

**The agent needs a whole S3 folder: use `s3_mount`.** The folder is mounted into the sandbox. The session object reports where (`mount_path`), the bucket's AWS Region (`region`), and whether finished work goes there (`is_output`). It also carries `mount_as`, either `"read_write"` or `"read_only"`. That value was fixed at creation and applies each time the sandbox starts; it is not a reading of the folder's mode right now.

**The agent needs one file from S3: use `s3_object`.** A single object is copied into the sandbox rather than mounted. In the returned `BetaManagedAgentsS3ObjectResource`, `mount_path` means the full path of the copied file, and `s3_uri` names the object with `{session_id}` filled in. Its field list includes `region` but has no `mount_as` or `is_output`.

**The file or folder is already in the sandbox: use `sandbox_path`.** Nothing is mounted, the path is not checked to exist, and the agent must have the `read` tool enabled. The returned `BetaManagedAgentsSandboxPathResource` gives the absolute location in `path` and includes `is_output`.

| Returned field | `s3_mount` | `s3_object` | `sandbox_path` |
|---|---|---|---|
| Location in sandbox | `mount_path` (folder) | `mount_path` (file) | `path` |
| `s3_uri`, `region` | yes | yes | no |
| `mount_as` | yes | no | no |
| `is_output` | yes | no | yes |

All three types return `id`, `created_at` and `updated_at`. Each also returns `description` (what the item holds) and `instructions` (how the agent should use it), and either one is null if unset.